**Starting a fresh MCP tunnel integration**

A developer writing a new integration for MCP tunnels needs two things on each request. One is a WIF token with the `workspace:manage_tunnels` scope, and the other is the beta header shown here:

```
anthropic-beta: mcp-tunnels-2026-06-22
```

The Admin API's `/v1/organizations/tunnels/{tunnel_id}/rotate_token` is the wrong target for such work, since it is deprecated and scheduled for removal after a migration window. The right target is `/v1/tunnels` on the Claude API.